**Two counts that disagree**

A discrepancy between a plant's consolidated dataset and a raw export is "a finding about the export, not a number to choose between." So when the two give different counts, the morning production report shows both figures and labels where each came from. The two inputs have different jobs: freshness and classified key mismatches come from the dataset, which is the primary input, while native-grain rows come from the plan, output and downtime exports. The rule is written into the `daily-production-report` skill of the Claude for Manufacturing plugin.